Two developers at a tutoring startup disagree about what their desktop app really does. One says it runs Zoom lessons inside the app; the other thinks it only fetches a link to the meeting. They need to settle this before they can debug anything.

Settling it is the first check in the Meeting SDK Electron preflight runbook of the Zoom plugin, found in Anthropic's knowledge-work-plugins repository. The check is called confirming the integration surface: make sure the app is a Meeting SDK embed path for Electron, and not one that relies only on a REST `join_url`.

If the app does embed the Meeting SDK, one more caution from the runbook applies. Electron is a wrapper platform, as are Web and React Native, and wrapper platforms require extra runtime and bridge checks. The pair add those checks to their plan.